A screenwriting assistant for crime dramas asks for quick drafts. When Claude declines a scene, the developer wants the stand-in model to work at the normal pace, yet finds nowhere to say so: the request only says to use the default backups.

In server-side fallback on the Claude API, each fallback entry can carry its own `speed`, and that value overrides the `speed` on the request. A request in fast mode (`speed: "fast"`) can thus have a standard-speed fallback. With `fallbacks: "default"`, however, no entry can set `speed`.

The fix is to replace `"default"` with named models, one entry each, and set the speed there:

```json
{"model": "claude-opus-4-8", "speed": "standard"}
```

An entry that names a model without `speed` runs fast where fast mode is available and has room, and at standard speed otherwise.